Checkout at an online plant nursery sometimes stalls on the step where Claude writes care notes, and the developer is scattering print statements to learn where the time goes.

OpenTelemetry tracing replaces them, and Claude Platform offers it in two beta forms. SDK spans are emitted by the SDKs inside the application. They work on the Claude API, Claude Platform on AWS, Amazon Bedrock, Google Cloud Vertex AI and Microsoft Foundry.

API spans cover the Messages API and Managed Agents and are sent to destinations. They exist on the Claude API and Claude Platform on AWS only. A destination is added through the Admin API or the Console. On Claude Platform on AWS, it is added through Amazon's gateway with SigV4 and IAM, or through the Console.

If the nursery runs on Bedrock, Vertex AI or Foundry, SDK spans are its only option of the two.